How long a tool takes decides how the program handles Claude's call to it. Listing the packages in a repository is fast enough to answer on the spot, whereas running a package's test suite takes minutes and belongs in the background. Anthropic's async tool loop example for the Claude Messages API draws this line between its two tools, giving an immediate answer to `list_packages` and background execution to `run_tests`.